Seven explanations exist for a Claude API response that remains a refusal with the server-side fallback beta enabled. The likeliest is that a fallback model also declined, followed by a rate-limited or overloaded recommended model. Next come an excluded refusal category and a `"default"` setting with no accessible recommended model. The last three are a message thread skipping a fallback model, a schema on the request, and a tool call that was streaming. To learn which one applies, read `stop_details` and `usage.iterations` in the response.